A new hire at an architecture studio opens **Customize > Skills** in Claude and finds entries called "v2-final," "helper" and "MK stuff." She can't tell which one formats a site visit report, so she clicks through each entry to preview it and eventually asks a colleague.

Those entries are skills, approved workflows that the studio's owner provisioned for the whole organization, a feature of the Claude Team and Enterprise plans. The trouble lies in the naming. Provisioned skills should carry clear, descriptive names that let users grasp the purpose at a glance.

When the owner goes to **Organization settings > Plugins & skills**, clicks "Add" and chooses "Create a skill," the modal asks for a skill name and a description. A name such as "Site visit report" tells staff what the skill is for as they scan the list, which "helper" never did.